**I sent a Claude Tag update that adds a few Plugins and got a 400 back. Is there any way to see which one it didn't like, or do I have to add them one at a time to find out?**

If the error code is `plugin_not_available`, the error names them for you. In the beta Claude Tag organization API, that code comes with HTTP status 400 and means the update adds a Plugin that is not available to the organization. Its details object, `BetaPluginNotAvailableErrorDetails`, has a `plugin_ids` field, an array of strings. The array lists each identifier in your request that names no Plugin available to the organization, in the order you sent them, so you can compare it directly with your request.